**Where the Form.io plugin's server runs**

The user's own computer is where the server component of the Form.io plugin for Claude runs. Someone checking the plugin's Claude marketplace page will find that this locally running piece appears first among the included items, ahead of skills such as formio-actions and formio-api. The marketplace page gives this MCP server the name Formio MCP.